**The file is on one machine and the browser on another**

Ingrid manages grant applications for a youth orchestra. The budget spreadsheet sits on the computer that runs her application, while the automated browser runs elsewhere and can't read that computer's disk. She still needs the spreadsheet attached to a funder's form.

`BrowserFileUploadInput`, the input of the `file_upload` browser tool in the Claude Messages API, has two ways to name files:

```
paths: optional array of string or null
document_ids: optional array of string or null
```

`paths` lists file paths on the browser executor's filesystem. `document_ids` lists references to files the harness has staged, and it exists for deployments where the browser executor cannot read the caller's filesystem. That describes Ingrid's setup, so the upload uses `document_ids`. Each array has `minItems: 1`, so an array that is given must contain at least one item, and at least one of the two fields is required.